**What happens when a group is sent the setting it already has**

If an RBAC Group already holds `required` as its own installation setting for an organization-owned Plugin, sending `required` to that group again has no effect. The same goes for the organization-wide target when it holds the value itself rather than inheriting a marketplace default. This no-change behavior belongs to the Set Plugin Installation Setting endpoint, `POST /v1/organizations/plugins/{plugin_id}/installation_settings/{target}`, in the Plugins API that Claude Enterprise organizations use.